# Four wrong assumptions about members-only Sign in with Claude apps

Sign in with Claude is in beta. Its OAuth apps can be restricted to members of your Claude Console organization, and teams often misread how that works.

**"Every app needs Anthropic's review."** The standard route does: you publish, Anthropic reviews, and then any Claude user can sign in. An organization-only app needs no review. Select your organization under **Who can link** on the **Settings** tab and save. It is one of four cases that work differently, along with Linked billing, invoiced billing and an EU default workspace.

**"Colleagues can sign in as soon as the app exists."** A new app is in testing and admits only test users. The creator is already one. Anyone else, colleagues included, has to be entered under **Test users** on the **Settings** tab: type the Claude account email address, click **Add**, then click **Save changes**.

**"Active means public."** After you limit the app to your organization, the status reads **Active**, yet nobody outside the organization can sign in.

**"We can open it later with no effect on members."** Opening the app can stop members from signing in until Anthropic approves it. The option available under **Who can link** depends on the app's history:

- If Anthropic has approved the app, **Any Claude user** is available. The homepage must be on a proven domain, one that you have shown you control.
- If Anthropic hasn't approved it, **Test users only** is available. List up to 10 members under **Test users** before you save, and then publish the app.